**MCP hosts that render MCP Apps**

An MCP host that supports MCP Apps is the application that fetches an app's UI resource from a Model Context Protocol server and renders it. Without such a host, starting the server makes its endpoint available but shows no interface. Options for seeing an MCP App render include Claude on the web, Claude Desktop, and basic-host, the test host for development in the `modelcontextprotocol/ext-apps` repository.